**Q: New to Resumable Messages. If it's enabled, does a very long request on Claude Models on Google Cloud (Anthropic managed) always leave me something to continue from?**

Not with default settings. On that platform a request can end after 30 minutes, and when it does, there's no resumption token to continue with. The server timeout, meaning how long the API works on one request, defaults to 60 minutes, so it arrives too late. Send the beta header `resumption-2026-10-08` and set the top-level `server_timeout_minutes` field to a value from 15 to 29:

```json
"server_timeout_minutes": 20
```

The turn can then pause first, with `stop_reason: "server_timeout"` in a 200 response. Check for the token before resuming, because some stops still don't carry one.